A threat hunter at a software company suspects that someone is misusing an MCP server connected to Claude Enterprise and that an account has gained permissions it should not hold. Her team describes threats using standard attack frameworks and wants Claude findings expressed the same way.

Reco suits this work. It monitors Claude Enterprise for AI security threats, posture risks, and identity anomalies by ingesting activity logs and conversation data through the Claude Compliance API, the route by which security platforms access Claude activity. Reco detects MCP server abuse, permission escalations, and unauthorized access, and it surfaces violations mapped to MITRE ATT&CK, OWASP LLM Top 10, and more.

She cannot start alone: only the Primary Owner can enable the Compliance API, under Organization settings > API. Once an access key exists, the Claude Enterprise instance is connected to Reco.